**Q: Where do I get the API token for Claude Tag's Jira & Confluence connector?**

You create it in Atlassian. Sign in as the dedicated Atlassian account that you made for Claude (the one added to the Jira projects and Confluence spaces Claude should reach), then go to `id.atlassian.com/manage-profile/security/api-tokens` and create an API token. For the **Jira & Confluence** entry in Claude Tag, create the token without scopes.

Atlassian shows the token only once, so store it somewhere you can retrieve it. You'll need it when you fill in Claude Tag's connect form, along with the dedicated account's email address and your site's hostname.